**Claude Fable 5.1 read the wrong label off a 40-series line chart. Is one careful look all it can do?**

*I assumed vision was a single pass: image in, answer out.*

For complex visual inputs, a single pass isn't where Claude Fable 5.1 is strongest. Dense charts are the typical example. It does its best work on them when it can iterate: analyze the image, crop into the region that matters, then visually verify what it found, repeating as needed. On your chart, that would let it cut out the crowded legend area and check the label before answering. The loop needs tools. Running the model as an agent with a container that holds the raw image gives the full benefit, and an image-cropping tool alone also helps.